**Q: I've read that Claude ignores `allowed-tools` in skills served over MCP. Can I trim it from the `frontmatter` that my server returns, to keep the entry small?**

No, keep it. The `frontmatter` object in an MCP skill entry must have the same fields and values as the frontmatter in the skill's `SKILL.md`. Claude does ignore fields such as `allowed-tools`, `hooks`, and `model` in these skills, but if `SKILL.md` has them, the entry keeps them too.

As a simple case, take this `SKILL.md` header:

```yaml
---
name: pdf
description: Fill PDF forms
---
```

Its entry carries the same two fields and values:

```json
{ "name": "pdf", "description": "Fill PDF forms" }
```

Any further field in the file needs a matching member in the entry.